**Q: I maintain an MCP server with a tool that returns very large results when it runs in the background. What does Claude Code do with output that big?**

As of Claude Code 2.1.346, results from background MCP tools that run over 50,000 characters are saved to a file. The stated purpose is to use less context.

The 50,000-character threshold is not fixed for every tool. A tool can raise it with `anthropic/maxResultSizeChars`, so as the server's maintainer you have a way to lift the limit for a tool whose larger results shouldn't be saved to a file at that size. The change in 2.1.346 is described for background MCP tools specifically.